**Q: I've got a federation rule set up and now I want to see which workspaces are attached to it, then attach another. Is that done through the rule's update call, or is there something dedicated in the Python SDK?**

A: There is a dedicated sub-resource. The Anthropic Python SDK exposes it in the beta namespace as `client.beta.organization.federation.rules.workspaces`, and both operations use the path /v1/organizations/federation_rules/{federation_rule_id}/workspaces.

`list(federation_rule_id, **params)` sends a GET and returns `SyncPageCursor[BetaFederationRuleWorkspace]`. `add(federation_rule_id, **params)` sends a POST and returns one `BetaFederationRuleWorkspace`. The method is named `add`, not `create`. In both calls the rule's ID is the first argument. With `client` as your SDK client and `params` as a dict of request parameters:

```python
workspaces = client.beta.organization.federation.rules.workspaces
page = workspaces.list(federation_rule_id)
added = workspaces.add(federation_rule_id, **params)
```